A minimal fallback credit flow in the Python SDK (Claude Messages API, beta) tries `claude-opus-5-5` first. If `stop_details` reports a refusal, it resends the same messages to `claude-opus-4-8` with the refusal's token, which must happen within 5 minutes. A single helper supplies caching and the beta to both requests.

```python
client = anthropic.Anthropic()

def send(
    model: str, messages: list[BetaMessageParam], token: str | None = None
) -> BetaMessage:
    return client.beta.messages.create(
        model=model,
        max_tokens=1024,
        cache_control={"type": "ephemeral"},
        messages=messages,
        fallback_credit_token=token or anthropic.omit,
        betas=["fallback-credit-2026-07-01"],
    )

response = send("claude-opus-5-5", messages)
details = response.stop_details
if details and details.type == "refusal":
    response = send("claude-opus-4-8", messages, details.fallback_credit_token)
```